According to its description, the Code with Claude session on Claude on AWS, a 45-minute session about running Claude Code in Amazon Bedrock, sends attendees away with a working agentic development environment on Bedrock. The description's exact promise is: "You'll leave with a working, team-tuned agentic dev environment on Bedrock." The team tuning follows from the session's work of teaching Claude Code the team's conventions with CLAUDE.md.